Marta heads IT at a mid-sized architecture firm, and her rule is that beta features stay out of company-wide rollouts. Months ago she put one Claude feature on her waiting list: a way to authorize connectors for all staff from one place. Now she wants to know whether its status has changed.

It has. Anthropic announced in the Claude changelog that enterprise-managed authorization for connectors is generally available. The entry's summary reads: "Central authorization for MCP connectors leaves beta and adds support for Datadog, Notion, and Slack." MCP connectors link Claude to other services, and central authorization means that admins provision them through the organization's identity provider.

Because the feature has left beta, Marta's rule no longer blocks it. The changelog lists it for Team and Enterprise accounts, and Okta is the first identity provider it works with, so she checks that her firm matches both.